`PairedDelta` pairs results by test case, which makes it a more powerful check of whether a variant differs from a reference than lining up two `SplitScore` confidence intervals. Both types come from hillclimb state schema v2 (claude-api skill eval reports). A `SplitScore` is a score with optional `ci_lo` and `ci_hi` bounds, compared unpaired. Taking differences within each case cancels between-case variance, so the paired delta can be clearly non-zero even when the two unpaired intervals overlap.